Supported model IDs for background compaction (beta `compact-2026-09-04`), in which a summary is requested while the conversation continues, fall into five families on the Claude API.

- Opus: `claude-opus-5-6`, `claude-opus-5-5`, `claude-opus-5`, `claude-opus-4-8`, `claude-opus-4-7`, `claude-opus-4-6`
- Sonnet: `claude-sonnet-5-6`, `claude-sonnet-5-5`, `claude-sonnet-5`, `claude-sonnet-4-6`
- Haiku: `claude-haiku-5-5`
- Fable: `claude-fable-5-2`, `claude-fable-5-1`, `claude-fable-5`
- Mythos: `claude-mythos-5-2`, `claude-mythos-5-1`, `claude-mythos-5`, `claude-mythos-preview`

Cloud platforms such as Amazon Bedrock carry their own subsets of this list.